**One of my tools just deletes a temp file and has nothing to say. What goes in `Content` when I report back to Claude Managed Agents from C#?**

Send a short placeholder. A custom tool result in Claude Managed Agents (beta) holds its output in `Content`, as a list with a `BetaManagedAgentsTextBlock`. When the tool's text is null or empty, put "(no output)" in that block, and otherwise use the text itself:

```csharp
var result = new BetaManagedAgentsUserCustomToolResultEventParams
{
    CustomToolUseID = call.ID,
    Content = [new BetaManagedAgentsTextBlock { Text = string.IsNullOrEmpty(text) ? "(no output)" : text }],
    IsError = false,
};
await client.Beta.Sessions.Events.Send(session.ID, new() { Events = [result] });
```

In this snippet, `call` is the `BetaManagedAgentsAgentCustomToolUseEvent` you ran and `text` is the string your tool returned.